**`CLAUDE_CODE_EXIT_AFTER_STOP_DELAY`**

`CLAUDE_CODE_EXIT_AFTER_STOP_DELAY` is a Claude Code environment variable that holds a time in milliseconds. It sets how long Claude Code waits after the query loop becomes idle before it exits automatically. The variable is useful for automated workflows and for scripts that use SDK mode. The example value below makes the wait five seconds.

```bash
export CLAUDE_CODE_EXIT_AFTER_STOP_DELAY=5000
```